**Checking whether a workload uses an API key or federation**

*How do I tell which credential my service is really using for the Claude API?*

Run this CLI command from inside the workload:

```bash
ant auth status
```

It reports the credential source that won the precedence chain, which is the ordered list of places the Anthropic SDK searches for credentials. That tells you whether requests rely on a static API key or on Workload Identity Federation, where a JWT from your identity provider is exchanged for a short-lived Anthropic access token. Inspecting the SDK debug logs is an alternative way to get the answer.

The check is useful during migration because `ANTHROPIC_API_KEY` outranks the federation tiers. While that variable is set, expect the key to win over federation.